# How to use an unlisted identity provider for Linked billing client authentication

Suppose your back end gets its tokens from an in-house OpenID Connect provider instead of AWS, Google Cloud, or Kubernetes. You can still use Linked billing, the Claude API beta through which customers pay for your product's Claude usage from their own Claude organization. The back end identifies itself through Workload Identity Federation with short-lived tokens from your own provider, and any OpenID Connect provider can be registered as a federation issuer.

The goal is a working client assertion: a short-lived JWT, issued to your back end by that provider, which proves to Anthropic's authorization server at `auth.claude.com` that a request is your app's. With the Admin role, work through the OAuth app's **Client authentication** tab in the Claude Console.

1. **Add the issuer.** Click **Register a new issuer**, complete the form, and click **Register**. Select it as the **Identity provider**.
2. **Define a match.** Enter a **Subject pattern** for the `sub` claim of your back end's tokens, or put claim conditions under **Advanced match options**. Go as narrow as the back end allows, since any token from this provider that matches will be accepted.
3. **Save.** The **Expected audience** appears only after you click **Save**.
4. **Configure issuance.** Have the provider write that audience into `aud`, and choose a brief lifetime.

| Token property | Requirement |
|---|---|
| `sub` (or other claims) | Fits the pattern or conditions you set |
| `aud` | Exactly equal to the **Expected audience** |
| Lifetime | Short, and within the issuer's maximum lifetime, 1 hour by default |

Lifetime matters because an intercepted assertion stays usable by whoever holds it until expiry.